**Q: How is the assessments part of the anthropics/healthcare protocol template broken up? Mainly wondering where unanticipated problems go.**

Section 8, Study Assessments and Procedures, of `FDA-Clinical-Protocol-Template.md` in Anthropic's clinical-trial-protocol skill has four subsections:

- 8.1 Efficacy Assessments
- 8.2 Safety and Other Assessments
- 8.3 Adverse Events and Serious Adverse Events
- 8.4 Unanticipated Problems

Unanticipated problems, abbreviated UP, get the last of these, separate from the adverse event material in 8.3. Subsection 8.4 is divided into three parts: 8.4.1 Definition of Unanticipated Problems (UP), 8.4.2 Unanticipated Problem Reporting, and 8.4.3 Reporting Unanticipated Problems to Participants. It thus covers the definition first, then reporting, then reporting to participants.